# `background_tasks` and `session_crons` in `SubagentStop` input

`background_tasks` and `session_crons` are two arrays in the input of a Claude Code `SubagentStop` hook, the hook that runs when a subagent has finished responding. They are the same arrays that Stop hooks receive. Both are scoped to the parent session and not to the subagent that just finished. In the input JSON they can be empty, as in this excerpt:

```json
{
  "hook_event_name": "SubagentStop",
  "background_tasks": [],
  "session_crons": []
}
```